The `handsontable` skill is one of two skills in Handsontable Skills, a plugin in the Claude marketplace. Its description says to use it whenever the user asks about Handsontable DataGrid, which it calls "a JavaScript data grid with spreadsheet-like UX." The description also lists triggers, meaning the cues for using the skill, and these include mentions of "handsontable", "HotTable" and "data grid".